The marketing manager of a bakery chain has to explain last quarter's pre-order numbers to owners who skim past tables and charts. She would rather hand them a written account or a short video with a voice walking through the figures.

Claude Data, the product formerly called Claude Dashboards, covers this. According to Anthropic's Claude changelog, Claude can help draft data stories or narrated videos from a user's metrics. The output is a draft: it is meant for the user to review before sharing it. So the manager works with Claude on a draft story or narrated video built from her pre-order metrics, checks it herself, and only then passes it to the owners. Claude Data needs a data connector, such as a warehouse or CRM.